Legacy ZDR, short for legacy zero data retention, does not necessarily cover every Claude model. Certain models require 30-day data retention, and a call to one that falls outside the organization's Legacy ZDR arrangement is refused by the Claude API with a 400 `invalid_request_error`:

```text
In order to access this model, your organization or workspace must have data retention enabled.
```

Claude Mythos models are an exception: for them the refusal comes back as a 404 `not_found_error`.